The author of an internal release-notes tool knows it gets plenty of use at her software company, but the totals don't say who is using it. She would like to ask those people for feedback.

On the Claude API's Get Plugin Usage endpoint (`GET /v1/organizations/analytics/plugins`, beta organization analytics), `group_by[]` breaks usage out by `user_id`, `rbac_group_id` or `product`, giving rows per member, per RBAC group or per product surface.

```
GET /v1/organizations/analytics/plugins?date=2026-05-05&group_by[]=user_id
```

Each grouped row carries the requested dimension value as an additional field, and grouped results paginate through `next_page` just as ungrouped ones do. The parameter accepts at most 100 entries, and an unsupported dimension returns 400. The API key must have the `read:analytics` scope.